"Key Patterns" is the part of `simple-commands.md`, in the command-development skill of Anthropic's plugin-dev plugin, that collects seven reusable shapes for Claude Code slash commands. In order, they are read-only analysis, git operations, single argument, multiple arguments, fast execution, file comparison and context gathering. Each comes with a short Markdown template and a "Use for" line that names the kinds of task it suits.